**Calling Claude on Amazon Bedrock from a shell, without an SDK**

A signed request to Claude Opus 5.6 on Amazon Bedrock can be sent from the command line in two steps, once the account meets that model's data retention requirement. First, export your AWS CLI credentials into the environment. Second, let cURL do the AWS SigV4 signing: the access key and secret go in `-u`, the session token goes in `x-amz-security-token`, and the signing string for `us-west-2` is `aws:amz:us-west-2:bedrock`. The target is the model's `invoke` URL on `bedrock-runtime`.

```bash
eval "$(aws configure export-credentials --format env)"

curl https://bedrock-runtime.us-west-2.amazonaws.com/model/global.anthropic.claude-opus-5-6/invoke \
  --aws-sigv4 "aws:amz:us-west-2:bedrock" \
  -u "$AWS_ACCESS_KEY_ID:$AWS_SECRET_ACCESS_KEY" \
  -H "x-amz-security-token: $AWS_SESSION_TOKEN" \
  -H "content-type: application/json" \
  -d '{
    "anthropic_version": "bedrock-2023-05-31",
    "max_tokens": 1024,
    "messages": [{"role": "user", "content": "Hello, world"}]
  }'
```